**Q: My multi-agent tasks all passed after I folded a subagent with the single-agent-loop-kit. That means I can skip their traces, right?**

No. Folding moves a subagent's work into the main agent as a skill and tools, and Anthropic's single-agent-loop-kit asks you to open the trace of every task that runs that work together with another agent's, even if the task passed. These are the chain tasks. In each trace, check that what one side found, such as the id, the date or the eligibility result, was actually used by the other side. The kit's reason is that a fold removes one handoff and can leave the handoffs around it worse.